**Our wrapper forwards every configured credential to `AnthropicAWS`: `api_key`, access keys and `aws_profile` together. Which one gets used?**

The API key. The beta Claude Platform on AWS client resolves authentication in a fixed order, shown here with the Python option names:

1. `api_key`, sent as an `Authorization: Bearer` header
2. `aws_access_key` plus `aws_secret_key`, used for SigV4 (AWS Signature Version 4) signing
3. `aws_profile`, used for SigV4 with that named profile
4. The `ANTHROPIC_AWS_API_KEY` environment variable, sent as a bearer header
5. The default AWS credential provider chain, used for SigV4

If your wrapper stops passing `api_key`, the access key pair takes over, and the profile applies only when neither is passed. Each of the three creation-time options outranks both the environment variable and the default chain.